To give the analysis delegate a different model in the ACME retail demo from anthropics/commerce-agents, set `MERCHANT_ANALYSIS_MODEL`. To add the hosted sandbox, set `MERCHANT_ANALYSIS_CODE_EXECUTION=1`. Analysis itself needs no switch, since it is already on in this example. The configs for both of the demo's agents are kept in the file `api/agent_config.py`.